A recipe voice assistant on Claude Sonnet 4.6 always skipped the first item of each Claude API response and read the second aloud. After the team removed the fixed reasoning allowance, some replies crashed the parser because the response held just one item.

The parser assumed a thinking block, the content block that carries Claude's reasoning, would always be present. With extended thinking (`"enabled"` plus `budget_tokens`), Claude Sonnet 4.6 thinks at the start of each assistant turn, so the shortcut held. With adaptive thinking (`thinking.type` set to `"adaptive"`), it thinks only when the request calls for it, and some responses arrive with no thinking block.

Code that expects thinking in every response must be updated to read by block type. In the Python SDK, where `response` comes from `client.messages.create`:

```python
for block in response.content:
    if block.type == "text":
        print(block.text)
```

This loop works with or without thinking.